When web join is not allowed, an admin has to enable the web client, and the Zoom Meeting SDK for Web returns `3603` NOT_SUPPORT_WEBCLIENT. With browser join disabled, the user turns to the Zoom desktop or mobile app (`3611` USE_DESKTOP_OR_MOBILE). TSP audio does not work on web, leaving computer audio or phone (`3608` TSP_NOT_SUPPORT). An email blocked by an admin goes to the account administrator (`3620` EMAIL_BLOCKED), and a server timeout calls for retrying (`3621` NO_RESPONSE_FROM_WEB). The Zoom plugin for Claude files these under platform restrictions in its error-code reference.